Suppose a member of a Claude Enterprise organization has calculated some variances on their own. They share the figures with Claude and request help drafting a summary. Claude answers, and the next step is up to the member. In unified Claude, where chat and Claude Cowork share one conversation, this pattern of asking, getting a response, and choosing what follows is called chat. The other kind of work there is agentic work.